**Q: I've got an all-hands next week and a very dry quarterly report. Someone said Claude could turn it into a little video. How does that work?**

The product is Claude Motion, announced on October 8, 2026 in beta on Team and Enterprise plans. Typing "/motion" in the Claude message box brings up the Motion option. Claude builds an animation from your prompt, and it plays like a short video. Turning a quarterly report into a 30-second explainer for an all-hands is one of Anthropic's own examples, along with adding motion to a chart in a board deck and making a product walkthrough for customer onboarding. You can adjust the result in the editor or ask Claude to change it, then download it as an MP4 file.